Administrators of a managed Claude Code deployment may want to keep users from running setup diagnostics inside a session. The in-session entry points are `/doctor`, the setup checkup skill, and its alias `/checkup`. Both disappear when the environment variable `DISABLE_DOCTOR_COMMAND` has the value `1`. One route stays open: typing `claude doctor` in a terminal continues to work. The setting can go under the `env` key of a `settings.json` file:

```json
{
  "env": {
    "DISABLE_DOCTOR_COMMAND": "1"
  }
}
```